**Q: Is there a plugin that lets Claude Code look at my email, calendar and Teams, or is it limited to my code files?**

There is one in the Claude marketplace called Colibird. It is a plugin made up of skills that help Claude Code read your Mail, Calendar, Teams and OneDrive, along with your files and Office documents. It works with either a Mac or a Windows PC.

The reading happens through Colibird's own connector, which is named LMCP. The plugin has a prerequisite: its listing states that the LMCP app is required, so you need that app as well as the Colibird plugin for Claude Code to read that material.